Omitly, a Claude marketplace plugin of free on-device PDF tools, includes four items. The first is a component also named Omitly, which runs on the user's computer. Next is omitly-pre-send, described as the last step before a PDF leaves the firm. The third, omitly-redaction, checks a local PDF for sensitive content that is still exposed or recoverable. The last is the `/check` command.